`meeting.started`, `meeting.ended` and `meeting.participant_joined` are the three meeting events that the Zoom plugin's `setup-zoom-webhooks` skill lists among common Zoom webhook events. `meeting.started` means that a meeting has started, `meeting.ended` means that a meeting has ended, and `meeting.participant_joined` means that a participant joined a meeting. The skill, kept in anthropics/knowledge-work-plugins, points to `references/events.md` for the complete reference of event types.